**Q: First time doing this. What do I actually type to kick off the quick setup for Claude on my GitHub repo?**

Begin by installing the GitHub CLI from cli.github.com. If you aren't signed in to it yet, sign in from your shell:

```
gh auth login
```

Still in your shell, start Claude Code from the repository that you want to connect:

```
claude
```

At the Claude Code prompt, start quick setup of the Claude Code GitHub Action:

```
/install-github-app
```

Setup may report that the GitHub CLI is missing permissions. In that case it prints a command. Run that command, then start again. You also need admin access to the repository, and the repository must be on github.com.